**Avoiding the typical AI-generated look in Canopy**

Purple gradients, excessive rounded corners everywhere and a generic "modern" aesthetic are named as typical AI-generated traits to avoid, in favor of something distinctive, professional and functional. The chosen route is a mix of deep greens, warm earth tones and amber accents (a forest canopy palette), information density inspired by JIRA but with better whitespace, and subtle organic touches. This goal and recipe come from the aesthetic guidelines for Canopy, a project management app specified in `prompts/canopy/BUILD_PLAN.md` in the archived repository anthropics/riv2025-long-horizon-coding-agent-demo.